# Decision guide: which lesson of the advanced MCP course matches your question

A developer with a specific question about the Model Context Protocol (MCP) can use the outline of the Claude Academy course "Model Context Protocol: Advanced Topics" to find the lesson that addresses it.

**If the question is about sampling,** start with "Sampling" and continue to "Sampling walkthrough". The walkthrough is lesson 2 of 11 and needs roughly 15 minutes.

**If it concerns logging or progress updates,** the topic lesson is "Log and progress notifications", and "Notifications walkthrough" follows it.

**For roots,** take "Roots" and then "Roots walkthrough". Sampling, notifications and roots are the three topics grouped under "Core MCP features", and every one of them has a walkthrough placed right after its topic lesson.

**When the question is about messages or transports,** look under "Transports and communication", which has five lessons. The course teaches two MCP transports, named STDIO and StreamableHTTP.

| What you want to study | Lesson to open |
|---|---|
| The types of JSON messages | "JSON message types" |
| STDIO | "The STDIO transport" |
| StreamableHTTP | "The StreamableHTTP transport" |
| StreamableHTTP in more detail | "StreamableHTTP in depth" |
| State with StreamableHTTP | "State and the StreamableHTTP transport" |

The two transports receive different amounts of coverage. STDIO gets a single lesson, while StreamableHTTP gets three. Someone whose question involves state should pick "State and the StreamableHTTP transport", the last of those three, which is the StreamableHTTP lesson devoted to that subject.